**Does session data stay in your network with Claude Code?**

Model calls, claude.ai connector calls, token redemption, and the transcript of what Claude reads and writes all go to Anthropic as API calls, even when Claude Code session traffic passes through a proxy that you host. Descriptions of requests, called checks, go there too before the requests are forwarded, and so does relayed GitHub traffic when a session uses Anthropic-managed git. This is how the self-hosted Agent Proxy works: hosting it in your network does not keep all session data there.